`VideoFrameEventArgs`, in the WPF version of the Zoom plugin's Video SDK Windows guide (Anthropic's knowledge-work-plugins repository), is the event argument class for video frames. It derives from `EventArgs` and has two properties: `Frame`, typed as the WPF image class `BitmapSource` instead of a Bitmap, and `UserId`, a string.

```csharp
// WPF uses BitmapSource instead of Bitmap
public class VideoFrameEventArgs : EventArgs {
    public BitmapSource Frame { get; set; }  // WPF type
    public string UserId { get; set; }
}
```